When a remote MCP server replies to a tool call from Claude with an `input_required` result, and a further call arrives that answers it, those two steps together count as one unit. A server that asks for input, gets the answer, and then asks again and gets a second answer has used two of these units. In MCP elicitation (the protocol's mechanism for requesting input from the person, specification version 2026-07-28), the unit is called a round.